Say a team created an MCP tunnel to its private MCP servers while a test workspace was selected in the Claude Console, and now wants to archive it while working in a production workspace. The tunnel still belongs to the test workspace, so the team has to switch the sidebar workspace picker back to it before using **Archive**, an irreversible action. The extra step exists because MCP tunnels on Claude Platform, a research preview feature, are workspace-scoped.